A customer support manager keeps finding homemade reply procedures that agents have added to Claude on their own, each slightly different from the official one. He wants agents to stop adding their own without losing the approved set.

The control is the "User-created skills" setting for Claude Team and Enterprise organizations. Skills are packaged workflows, and by default users can create their own in Claude and upload skill files to their personal skills list.

To change that, an owner goes to Organization settings > Plugins & skills, clicks the "Policy" tab, and turns off "User-created skills". From then on, users can't create skills in Claude or upload skill files. Skills that the organization provisioned and Anthropic's built-in skills stay available, and the agents can still enable and use them.